# Design note: retry or stop in a Claude Desktop configuration pipeline

**Context.** Our pipeline keeps the Claude Desktop Enterprise Admin Console configuration in version control and applies it with the Admin API endpoint `https://api.anthropic.com/v1/organizations/desktop_config`. This note settles which of three failures the job repeats by itself.

**Repeat after waiting: `429`.** The Admin API allows 100 requests per minute per organization, and the allowance is shared among Admin API requests instead of being reserved for this endpoint. Our job may therefore see `429` after sending only a few calls, if other Admin API automation in the organization is busy. The job reads the `retry-after` response header, sleeps for the number of seconds it states, and sends the request again. We do not pick a delay of our own.

**Stop and return to the author: `400`.** This status says that the server refused the document we submitted. None of it is stored, so the previously saved configuration stays as it was and the pipeline needs no rollback step. The document has to be corrected first. One avoidable cause is sending `version`, `checksum`, or `updated_at` in the write body, so the job strips those fields.

**Stop and notify the key's owner: `401`.** The key in the `x-api-key` header is unknown to the server, or it was deleted, disabled, or has expired. Waiting doesn't address any of these. The Primary Owner can create a replacement under **Organization settings > API** in the Claude Desktop deployment's organization, and must copy it right away because it can't be viewed again.

**Known gap.** The console checks more before saving than the API does, so a successful write can still store a connection that users' apps can't use.